`agent_name` is not a unique key for threads in a Claude Managed Agents (beta) workflow run, because several threads of one run can carry the same name. A workflow run executes an agent-written program, and each of its agents works in a session thread. Tell those threads apart by `session_thread_id`. Threads can't be mapped to phases either: no event or field says which phase a thread works in. To follow a run's progress, use its phase events, `workflow_run.phase_started` and `workflow_run.phase_ended`.